**A trash icon in place of the actions menu**

In a control's details on the claude.ai Security posture page, an attestation may show a trash-icon button where the actions menu would otherwise be. Ended attestations on automatic or information-only controls are among those that do. That button clears the attestation, which any member able to attest on the page can do. Where the menu is present, at the end of the attestation's line, the equivalent entry is named **Clear attestation**.